While testing an automatic ticket sorter, a QA engineer named Hana sees only the final replies and has no way to tell which team's instructions produced each one.

The `route()` function in the Claude Cookbook notebook "Basic workflows" (December 19, 2024) shows a way to make that visible. This Python sample, which is not production code, classifies an input and then answers it with a specialist prompt. For every ticket it prints three things: the available routes (`['billing', 'technical', 'account', 'product']` in the support example), a "Routing Analysis" containing the selector call's reasoning, and the selected route.

```python
print(f"\nAvailable routes: {list(routes.keys())}")
print("Routing Analysis:")
print(reasoning)
print(f"\nSelected route: {route_key}")
```

After printing these, the function returns the reply generated with the chosen specialist prompt. Hana can compare each printed decision with the answer that follows it.